Rotation of `ANTHROPIC_ENVIRONMENT_KEY` is the operator's response to exposure in Claude Managed Agents self-hosted sandboxes. The key, formatted `sk-ant-oat01-...`, grants access to one environment's work queue, which a worker on your infrastructure polls for sessions to serve. Anthropic cannot fast-revoke this key after a leak, so custody and rotation rest with you. Keep it in a secrets manager, and replace it each time it is exposed. Environment keys are generated in the Console, on the environment's page.